To act on a contract problem, a lawyer needs to see what the team wanted, what the vendor wrote and what to send back. A finding therefore quotes the playbook position and the exact contract text, names a gap type, rates legal risk and business friction, and explains the business consequence plainly in a sentence or two. It ends with a paste-ready redline and the fallback position, or "escalate to [person]" where the playbook has none. Claude is told to produce this for each deviation in Step 3, Term-by-term comparison, of the commercial-legal plugin's vendor-agreement-review skill in anthropics/claude-for-legal.